**The egress gateway as two connections**

The egress gateway of self-hosted Claude Managed Agents sits between the sandboxes and the public hosts they call, and it can put a vault credential's value into a request header. Its settings are easiest to learn by asking which connection each one describes.

One switch comes before both connections. `egress.gateway_enabled` is `false` by default. Setting it to `true` makes the server work with the gateway, and only then does the server accept vault credentials of type `environment_variable`.

*Gateway to server.* The server opens a second listener that serves the gateway and nothing else. Its address is `egress.gateway_listen`, and the default, `:8410`, listens on every interface. The gateway presents a key to the server, and `egress.gateway_key_file` is the path of the file that holds that key. It is required and has no default.

*Sandbox to gateway.* Sandboxes reach the gateway's proxy port at the `host:port` in `egress.gateway_proxy_address`. The path of the PEM certificate of the gateway's certificate authority goes in `egress.ca_cert_file`. Both are required, and neither has a default.

Two lists then limit what passes through. `egress.allowed_hostnames` (environment variable `CMA_EGRESS__ALLOWED_HOSTNAMES`) has no default and holds the exact public hostnames that sandboxes can reach. The entry `api.example.com` opens port 443 for `https` URLs and port 80 for `http` URLs, while `api.example.com:8443` opens port 8443 and no other. `egress.swap_header_names` holds the request headers that can receive a credential's value. Its default is `Authorization`. A list that you write replaces this default, so `Authorization` belongs in your list beside any header you add.